A finance director at a logistics company wants to learn why margins fell, a question that touches sales tables, contracts and an in-house cost formula. She worries that Claude will start from the wrong tables and build everything on them. With Claude's Databricks integration, complex analyses may require multiple steps, so the recommended practice is to ask for a plan first and review the approach Claude proposes.

She might write: "Before running anything, give me a plan for explaining our margin decline." A plan could involve SQL queries through Genie, document lookups through AI Search, and the company's custom Unity Catalog functions. Since findings from one query can inform the next, reading the proposal lets her correct the approach before the analysis begins.